**Matching Anthropic's brand colors precisely**

Precise brand matching is handled with RGB values, and the mechanism for setting them is the `RGBColor` class in python-pptx. Text color depends on the background behind it, a feature labeled "smart color selection," and the hierarchy and formatting of the text are kept intact. This is the color handling described in the `brand-guidelines` skill, a set of custom instructions for Claude that Anthropic's article "How to create Skills" presented on November 19, 2025.